**Q: I just upgraded to Claude Max. Do I get actual humans for support now, or is it still only a bot?**

You get both. Subscribers on the Claude Pro, Max and Ultra plans have full access to three things: all help documentation, Fin (Anthropic's AI support bot), and further assistance from the human Product Support team. Owners of Team and Enterprise plans and Console Admins have the same access.

The Product Support team helps you through the support messenger. You start by chatting with Fin, which passes your inquiry along when it requires additional investigation or the team's input. Keep in mind that this human help is written and is not a live chat or a phone call.